`cannot_sign_out_managed_member` is an HTTP 403 error for Sign Out User in the Claude platform's beta organization Users API. It means the member has the `managed` role and the API key or token used for the request cannot sign them out. The error message says which keys and tokens can.

```
error_code: "cannot_sign_out_managed_member"
```